**`toolset_name` is required on results as well as calls**

`toolset_name` appears in both directions when you use Claude Platform's computer use toolset, `computer_toolset_20260801`. Claude sets it to `"computer"` on each `tool_use` block, and your application repeats it on the `tool_result` that answers the block. It sits next to `"type": "tool_result"` and `tool_use_id`, which holds the `id` of the call. The outcome makes no difference: successful, failed and skipped actions all carry it.

```json
{
  "type": "tool_result",
  "tool_use_id": "toolu_01Sb4g7TkY9wLu3pX6zM8eQc",
  "toolset_name": "computer",
  "content": "typed: hello"
}
```